Microsoft Foundry is one of the platforms where Claude vision, meaning image input, is Available. Support comes through the Messages API and extends to all Claude models. The Foundry entry has no note limiting the image source type and none setting a platform-specific size, which sets it apart from Amazon Bedrock, where Messages API images must be base64 and no larger than 5 MB once encoded. No Managed Agents entry is listed for vision on Foundry.